A junior developer at a tutoring company has been asked to automate Zoom class sessions from the company's server. She has never used the Zoom REST API and wants to know what to learn first.

The `build-zoom-rest-api-app` skill is the Zoom REST API reference skill in the partner-built Zoom plugin for Claude, in Anthropic's knowledge-work-plugins repository. It gives newcomers a seven-step Quick Start Path:

1. Run preflight checks first (`RUNBOOK.md`).
2. Understand the API design (`concepts/api-architecture.md`).
3. Set up authentication (`concepts/authentication-flows.md`).
4. Create a first meeting (`examples/meeting-lifecycle.md`).
5. Handle rate limits (`concepts/rate-limiting-strategy.md`).
6. Set up webhooks (`examples/webhook-server.md`).
7. Troubleshoot issues (`troubleshooting/common-issues.md`).

Following this order, she creates her first meeting only after preflight checks, API design and authentication are done. Rate limits and webhooks come afterwards, and the last file covers token refresh, pagination pitfalls and common gotchas.